A bookkeeper at a small landscaping firm keeps invoices, quotes and job photos in Zoho WorkDrive. She would like to tell her AI assistant what she needs done with those documents in ordinary sentences, and she wonders whether Claude can be connected to them.

The Claude marketplace has a listing named Zoho WorkDrive for this purpose. The listing describes the Zoho WorkDrive MCP Server, which "lets AI assistants manage files and folders using natural language." Natural language means everyday speech or writing, so her requests can be phrased the way she would phrase them to a colleague.

To begin, she opens the Zoho WorkDrive page in the Claude marketplace at https://claude.com/marketplace/plugins/zohoworkdrive. That page has an "Add to Claude" link, which opens in a new tab.